A freelance photographer chose English the first time she spoke a prompt into Claude for iOS. Now she is working with clients in Milan and thinks through her shot lists in Italian. She would like to say them that way, and is considering reinstalling the app to get the original language question back.

Reinstalling is unnecessary. Dictation, the speech-to-text prompt feature in Claude for iOS and Android, has a language setting she can change:

1. Tap her initials in the upper right corner.
2. Select "Speech Input Language."
3. Choose Italian from the dropdown.

After that she taps the microphone icon in a chat and speaks her prompt in Italian. Italian is one of the 12 supported dictation languages, and like every language other than English, its support is in beta. The same three steps take her back to English.